**Found `client.beta.agents` in the Anthropic Python SDK, great. Sessions must be nested under it somewhere, right?**

Sessions have their own namespace next to agents. In the Anthropic Python SDK, Claude Managed Agents sessions are reached through `client.beta.sessions`, while agents are reached through `client.beta.agents`:

```python
client.beta.agents    # agents
client.beta.sessions  # sessions
```

The Anthropic TypeScript and Ruby SDKs use the same two paths, so `client.beta.sessions` is also the place to look in those languages. Both namespaces sit under `beta` because Managed Agents support in the SDKs is beta. That support covers the `/v1/agents` and `/v1/sessions` endpoints, among other resources.